**The `store` block in Claude apps gateway**

The `store` block of `gateway.yaml` points Claude apps gateway at its Postgres database through `postgres_url`. It also accepts the optional `readiness_grace_seconds`, which lets the gateway keep passing its health check through an Amazon RDS failover. Anthropic's AWS example, a working example rather than a supported production deployment, includes that key with the value `300` but leaves it commented out:

```yaml
store:
  postgres_url: ${GATEWAY_POSTGRES_URL}
  # readiness_grace_seconds: 300
```